To archive each completed answer, a Python astronomy Q&A site glues streamed text fragments from `claude-opus-5-6` together by hand. The developer would rather store the finished response in one piece.

For a streamed turn on a message thread (the beta feature that keeps a conversation on the server and sends only new messages), the SDK provides that finished response. In Python, TypeScript, and Ruby it comes from the stream object rather than from the thread helper:

```python
with thread.stream(...) as stream:
    reply = stream.get_final_message()
```

TypeScript code calls `stream.finalMessage()`, and Ruby code reads `stream.accumulated_message`. The helper records the response when the stream reaches `message_stop`, so the stream should be read to its end. A port to C#, Go, Java, or PHP would look elsewhere, because those SDKs expose the finished response on the thread helper.